Keeping one experimental agent from using up a Claude Max, Ultra, or Team plan's monthly API credits calls for a cap, because all covered usage in the linked Claude Console organization draws from one balance. The way to set that cap is to give the project a workspace of its own and then configure that workspace's spend limit.